**Q: The Claude Tag API returned `null` for a channel's reply mode, yet Claude only answers mentions there. Later the same read returned a mode, and I never wrote one. Is this a bug?**

This is expected when a person chose a mode in Slack that isn't stored, for example before the channel was set up. That choice still governs how Claude takes part in the channel, even while `reply_mode` shows `null`. A later read can return the person's mode in place of `null`.

For an audit, this means `null` tells you only that nothing is stored. It doesn't prove that Claude is using `automatic`. The behavior applies to the Claude Tag API beta, which only Claude Enterprise organizations can use.